Where should a developer start when planning for network issues, timeouts or other errors that interrupt a Claude Messages API stream? The recommended practice is to lean on what the Anthropic SDK already provides. A streamed response arrives as a series of incremental events, and the SDK can accumulate them into a message and handle errors without those capabilities being written by hand. These two built-in features are called message accumulation and error handling.